**Q: AI interview finished. How do I turn it into the context document for AI Fluency for K-12 Educators?**

Ask the AI to synthesize the conversation, in which it interviewed you about your teaching, into a short, reusable context document. The order matters: the document leads with your core values, followed by your role, your students and your goals.

Treat the result as a draft. Review it and fix whatever is wrong, then save it somewhere you will find it again. You need it later because this Claude Academy course has you reuse the document to give AI context about you and expand it as you go. One step remains after saving: tagging the document to the 4Ds, which are Delegation, Description, Discernment and Diligence.